**Q: My MCP client generates code that calls tools, and I'd like to know a tool's return type before writing that code. Is anyone in the MCP project working on this?**

Yes, it falls under the "tool result shape" work of the Model Context Protocol's Core Primitives Working Group. That work covers two things. One is return types that clients can discover before generating code, which is your case. The other is explicit result selection and routing that is independent of format, so that choosing a result and sending it somewhere doesn't depend on how it is encoded. These describe the scope of the group's proposals rather than a finished feature: the initial charter of 2026-11-11 listed the item as "Problem statement approved" with its target date still to be confirmed.